**An `@claude` comment in GitLab gets no reply**

Someone mentions `@claude` in a GitLab issue, merge request or review thread, and nothing happens. Begin by asking whether a pipeline ran at all. The beta Claude Code GitLab CI/CD integration is event-driven, which means GitLab has to launch a job before Claude can collect context and act. Confirm that the pipeline is being triggered by the route you chose: started manually, fired by a merge request event, or launched through a note event listener or webhook.